**Routing Claude traffic that shouldn't use EFS**

A platform's own requests belong in other Google Cloud projects, and so do requests for end customers who do not have Enterprise Frontier Safeguards (EFS). The cause is a refusal rule on Claude Models on Google Cloud (Google managed): a project with EFS turned on rejects requests to EFS-covered models unless they name an active user profile. With EFS, currently in beta, the Google Cloud project is what separates EFS traffic from other traffic.